Several Claude Code behaviors have to be configured from the shell, user settings, or managed settings, because `env` in `.claude/settings.json` and `.claude/settings.local.json` can't touch them. To stop `@` mentions of files and directories from expanding, use `CLAUDE_CODE_DISABLE_FILE_MENTIONS`. Attachment processing is switched off by `CLAUDE_CODE_DISABLE_ATTACHMENTS`, and the timer on an unanswered dialog is `CLAUDE_CODE_USER_DIALOG_TIMEOUT_MS`; both became restricted in v2.1.290. Screen reader mode uses `CLAUDE_AX_SCREEN_READER`, blocked along with every name starting with `CLAUDE_AX_`, including `CLAUDE_AX_STARTUP_QUIET_MS`.